An online retailer splits its Claude usage into several workspaces: one for product descriptions, one for customer chat, one for experiments. The platform engineer keeps a spreadsheet of how much traffic each is allowed and copies those numbers into an internal throttling service. The spreadsheet drifts out of date whenever someone changes a setting.

The Rate Limits API on Claude Platform replaces the hand-kept copy. Released on April 24, 2026, it lets administrators query configured rate limits programmatically. It covers two levels: the limits set for the organization and those set for its workspaces.

With an administrator running the query from a script, the throttling service can be fed the values that are actually configured for each of the retailer's workspaces, and the spreadsheet can be retired.